**single-cell-rna-qc: checking gene annotations**

The single-cell-rna-qc skill, found in the bio-research plugin of Anthropic's knowledge-work-plugins repository, advises checking gene annotations when running quality control on single-cell RNA-seq data. Its reason is that the prefix on mitochondrial gene names varies by species: mouse genes use mt- and human genes use MT-. The skill's script `scripts/qc_analysis.py` accepts the command-line parameter `--mt-pattern`, alongside `--ribo-pattern` and `--hb-pattern`, to set gene name patterns for different species.